`/v1/messages` requests that use the `code_execution` tool have the status "Not eligible" for zero data retention (ZDR) and "Not eligible" for HIPAA. The code execution tool runs Claude's Bash commands and file operations in server-side sandbox containers. The ZDR status follows from how those containers work: container data, which includes uploaded files, execution artifacts and outputs, is retained for up to 30 days.